To check a binder screen, it helps to have sequences that should pass and sequences that should fail. On the failing side go a shuffled version of a positive, one or two well-folded unrelated proteins of about the same size, and one or two format-matched binders made for different targets. On the passing side goes a known binder or the natural partner, taken from a deposited complex. A human paralogue (the closest one) and a mouse or cynomolgus orthologue may be added to test specificity and cross-reactivity. Anthropic's Binder Gauntlet guide recommends collecting these publicly sourced sequences in FASTA format as the reference panel.